**`ANTHROPIC_GOOGLE_CLOUD_BASE_URL` has two effects**

`ANTHROPIC_GOOGLE_CLOUD_BASE_URL` holds a base URL for Claude Models on Google Cloud (Anthropic managed). The first effect concerns the workspace ID: once the base URL is set, the beta SDK client no longer requires one. The second concerns the `ant` CLI (1.43.0 or later), where this variable or `--google-cloud-base-url` overrides the URL, and the Google token is sent to that address. A leftover value should therefore be removed:

```bash
unset ANTHROPIC_GOOGLE_CLOUD_BASE_URL
```